You look through a Claude workspace's options for a place to set a customer-managed encryption key (CMEK) and find nothing. Before suspecting the key, check how the workspace handles data, since Anthropic provides that option only on workspaces that retain it. Select **Standard data retention** for the workspace as the first step. The option that depends on this choice is labeled **Encryption key**.